Two cofounders of a pet-sitting marketplace disagree over a line in their request code. One thinks that `interleaved-thinking-2025-05-14` is a version pin, and the other thinks it switches something on. Their booking agent uses Claude Opus 4.5 on the Messages API.

The second cofounder is right. The string is a beta header, and beta headers give a developer access to experimental features and new model capabilities before those become part of the standard API. This one is for interleaved thinking, which lets Claude think between tool calls, for instance after a sitter's calendar comes back and before a booking is attempted.

The header is required on the Messages API for Claude Opus 4.5 and Claude Haiku 4.5, where the feature has beta status. On both models it takes effect only alongside the deprecated extended thinking.